Running an agent and keeping its conversation intact over several exchanges are jobs that fall to one resource in Claude Managed Agents (beta). An agent has to exist already, and so does an environment, since the two are created separately. What joins them is an instance of that agent within that environment, holding the history from one interaction to the next. That instance is called a session.